**Comparing the product, contact and order tools in the Squarespace plugin for Claude**

The Squarespace plugin for Claude includes three families of tools for running a Squarespace store: products, customer contacts and orders. Each tool name contains a verb (create, get, query or update), and the three families do not offer the same set of verbs.

| Verb in the name | Products | Contacts | Orders |
|---|---|---|---|
| create | `squarespace_create_physical_product`, `squarespace_create_service_product`, `squarespace_create_gift_card_product` | `squarespace_create_contact` | none listed |
| get | `squarespace_get_product` | `squarespace_get_contact` | `squarespace_get_order` |
| query | `squarespace_query_products` | `squarespace_query_contacts` | `squarespace_query_orders` |
| update | `squarespace_update_product` | `squarespace_update_contact` | none listed |

Products form the largest family, with six tools. Creation is split by product type, so physical products, service products and gift cards each have a tool of their own. The tools for existing products are not split that way: the plugin lists one get tool, one query tool and one update tool, and none of those names mentions a product type.

Contacts have four tools, exactly one for each verb.

Orders form the smallest family. The plugin lists only two order tools, `squarespace_get_order` and `squarespace_query_orders`, with no create or update tool beside them.

A naming pattern holds across all three families. The get tools use a singular noun (product, contact, order), while the query tools use the plural (products, contacts, orders).